# Network control in the Claude Code sandbox

Claude Code's `sandbox.network` setting is an object that determines which hosts, ports, and sockets a sandboxed command can reach. Outbound traffic from such a command passes through a proxy, and the proxy applies the lists in this object. By default the object is unset. No domain is pre-allowed in that state, and your permission mode decides what happens to each new host.

A typical configuration combines an allow list, a deny list, and a switch:

```json
{
  "sandbox": {
    "network": {
      "allowedDomains": ["github.com", "*.npmjs.org"],
      "deniedDomains": ["uploads.github.com"],
      "allowLocalBinding": true
    }
  }
}
```

With these values, GitHub and npm are pre-allowed, `uploads.github.com` is blocked, and commands can bind to localhost.

The object may appear in any of the four settings files: user (`~/.claude/settings.json`), project (`.claude/settings.json`), local (`.claude/settings.local.json`), or managed (what an organization deploys). Three sub-keys are exceptions. Claude Code reads `strictAllowlist`, `allowManagedDomainsOnly`, and `tlsTerminate` from fewer sources than the rest.

Two mechanisms can make the effective lists longer than what one file shows. The first is merging: Claude Code combines the array sub-keys across settings scopes, so a project can add domains to your user list, unless Claude Code is ignoring repository entries. The second is permission rules: when `WebFetch(domain:...)` allow and deny rules apply to the sandbox, Claude Code adds their domains to `allowedDomains` and `deniedDomains`. To understand why a host is reachable or blocked, check every loaded settings file and those rules.